A researcher looking for a US court opinion may start from a legal issue, a citation or a set of keywords. Claude can search opinions from any of those three starting points when it is connected to Midpage Legal Research, the Claude marketplace plugin for US legal research and litigation work. Access depends on having an account with Midpage.